**Our `marketplace.json` sits behind auth and the tokens expire fast. How does Claude Code fetch it?**

Register it in Claude Code's `extraKnownMarketplaces` setting with the `url` source type, which points directly at a `marketplace.json` file through its `url` field. That source accepts two optional fields for authenticated access: `headers` and `headersHelper`.

`headers` is where you list header values directly. `headersHelper` names a command that prints headers whose values are too short-lived to list in `headers`, so it fits your expiring tokens. `headersHelper` requires Claude Code v2.1.238 or later, so check the version on the machines that read this setting. If several settings files define the same marketplace name, v2.1.228 and later use the highest-precedence entry whole, so put the fields there.